**Q: I'm new to Claude plugins and trying to see what I'd be installing. How many skills come with Windsor.ai for Web Analytics, and what are they called?**

Seven skills are included in the Windsor.ai for Web Analytics plugin: google-analytics-4, google-business-profile, google-search-console, product-analytics, seo-tools, web-analytics-get-started and web-analytics-insights. The first three each cover a single Google product. Two others cover groups of tools: product-analytics reads from services such as Matomo and Amplitude, and seo-tools reads from services such as Semrush and Ahrefs. Of the last two, web-analytics-get-started handles setup, and web-analytics-insights reports, ranks, compares and trends performance across sources.